# How to list every model request in a Claude Managed Agents session on Amazon Bedrock

The List Events endpoint, `GET /anthropic/v1/sessions/{session_id}/events`, returns the history of a session. This procedure uses curl to collect per-request token usage and errors.

**1. Send a signed request.** The call is signed with AWS SigV4 and carries both a version header and the Managed Agents beta header.

```bash
curl https://bedrock.$AWS_REGION.amazonaws.com/anthropic/v1/sessions/$SESSION_ID/events \
    -H 'anthropic-version: 2026-10-21' \
    -H 'anthropic-beta: managed-agents-2026-04-01' \
    --aws-sigv4 "aws:amz:$AWS_REGION:bedrock" \
    --user "$AWS_ACCESS_KEY_ID:$AWS_SECRET_ACCESS_KEY" \
    -H "x-amz-security-token: $AWS_SESSION_TOKEN"
```

**2. Read the `data` array.** It holds the events, in chronological order by default and up to 1000 per page.

**3. Follow the cursor.** When more results exist, the response includes `next_page`, an opaque string that starts with `page_`. Repeat the request with that value unchanged in the `page` query parameter, for example by appending `?page=$NEXT_PAGE` to the URL. The field is omitted from the last page, so its absence is the signal to stop.

**4. Pair the model request events.** The agent's initiation of a model request produces `span.model_request_start`, and completion produces `span.model_request_end`. Match each end event to its start by comparing `model_request_start_id` with the start event's `id`. Gather all pages before pairing, so that both halves of each request are available.

**5. Read the results.** On the end event, `model_usage` gives the token usage for that request, and `is_error` tells whether it resulted in an error. Handle null as well as true and false for `is_error`.

To skip unrelated events, pass the two type names in the `types[]` query parameter.